A museum's audio-guide team has an old Python script that writes exhibit captions. It builds a single prompt string, calls `client.completions.create()` with `model="claude-2.1"`, and fails with a 404. The developer rewrites the call for the `anthropic` Python SDK 1.x, where Text Completions no longer exists, and expects the error to clear.

The rewrite alone will not fix it. Code from the Text Completions era usually pins a retired model, `claude-2.x` or `claude-instant-*`, and those names return a 404 on any SDK version. The ported call also needs a model that is still served, such as `claude-opus-5-6`:

```python
message = client.messages.create(
    model="claude-opus-5-6",
    max_tokens=256,
    messages=[{"role": "user", "content": "Write a caption for a bronze sundial."}],
)
```

Because the caption prompts were written for the completions style, the team should then validate them against the new model.